**Setting lab-value cutoffs by looking at earlier trials**

When a protocol writer has to pick a threshold for a lab value in the inclusion or exclusion criteria, the thresholds used by comparable studies offer a starting reference. For a mid-stage NASH study, the writer can ask Claude, "What eligibility criteria do Phase 2 NASH trials typically use? Show me HbA1c cutoffs". The request names a phase, a condition and the lab measure of interest. Claude looks up these precedents in the NIH/NLM trial registry through its ClinicalTrials.gov connector, under the use case called Systematic Protocol Design & Endpoint Benchmarking.